Nobody but an organization admin can obtain an organization-level login for the beta `anthropics/anthropic` Terraform provider. The admin gets it for the Claude API by running `ant auth login --profile admin --scope org:admin --base-url https://api.anthropic.com`. One follow-up is needed, because an existing `admin` profile retains whatever base URL its first login used, even after this command. To correct the stored address, the admin then runs `ant profile set base_url https://api.anthropic.com --profile admin`.